**Automatic retries in the Anthropic Python SDK**

The Anthropic Python SDK's automatic retry mechanism resends a request that fails with a connection error or with HTTP status 408, 409, 429, or 500 and above. The attempts are spaced with exponential backoff, meaning the wait grows between tries. When the API sends a `Retry-After` header on a rate-limit response, the SDK honors it. Retries cover only these failures, so a server-tool rate limit, which is reported inside a 200 response, is not helped by them.